Two developers at a robotics startup compare notes. On Hana's laptop, Claude's shell commands stay within the folders and hosts that IT listed. On Bram's, they don't, although both machines received the same desktop configuration.

Both use Code, the Claude Code interface embedded in Claude Desktop on third-party (3P). The sandbox's folder and network limits are keys "applied as managed policy": Claude Desktop supplies them to the session as policy, and Claude Code's own managed settings can replace that policy. A `managed-settings.json` file on Bram's laptop would be one explanation. There are others, because the limits on shell commands also depend on where the sandbox runs (not on Windows devices, for example) and on what runs outside it, namely hooks, local MCP servers, and mods. Hana has a side effect of her own to keep in mind, since the sandbox can hide saved logins.